Most of what Devon buys for his two-van window cleaning business is ordered by phone, with no paperwork written up in advance. He worries that a bill-checking tool will mark nearly every bill as a problem.

The ap-processor skill in Anthropic's small-business plugin does not do that. A purchase order (PO) records what was ordered and at what price, and many small businesses do not issue them. The skill states: "Absence of a PO is not an exception." It regards a missing PO as the normal state for a lot of the bills it handles, and it tells Claude to note the absence and move on.

There is one condition. If the owner has said they require POs above a dollar threshold, Claude treats a missing PO as a problem. Devon has set no such rule, so his bills without POs are simply noted.